Instructions for Claude is the setting that holds a user's standing rules for every task they run in Claude Cowork, such as tone or formatting preferences. To edit it, the user opens Settings and searches for "instructions". There is one exception to watch for in the results: if a separate field named Global instructions is also listed, that field is the one to use for Cowork tasks.